An office manager named Hana handles paperwork for a dental practice that keeps its books in Kick. Ledger lines are only part of her day. She also deals with documents, tasks and reports, and she asks whether a Claude connection reaches those too.

The Kick plugin for Claude, listed in the Claude marketplace, includes tools beyond the core accounting data. Two are for documents: `documents_query` and `documents_download`. Four more query tools are `entities_query`, `activity_query`, `tasks_query` and `reports_query`. The plugin also has two context tools, `context_browse` and `context_resolve`.

For Hana's question, the names that match are `documents_query` and `documents_download` for documents, `tasks_query` for tasks and `reports_query` for reports. All eight tools appear in the Tools list at claude.com/marketplace/plugins/kick-co.